**Q: My understanding is that the browser can't talk to the road trip planner's reviewer agent directly. Is that so?**

That is correct. Anthropic's road trip planner quickstart has two Managed Agents: a planner, and a reviewer that the planner lists in its `multiagent` coordinator roster. The app never accepts the reviewer's agent ID. Its ownership check, `ownedSession()` in `src/lib/client.ts`, only passes live sessions that belong to the planner agent in `claude-lock.json`. The reviewer's threads live inside the planner's sessions, and they are not addressable from the browser.